**Claude Tag API names by SDK language**

Four snake_case names in the Claude Tag API take a different casing in the Java, PHP, C# and Go SDKs. The first two filter lookups by Slack's own IDs. `include_inherited` is an option of Get Slack Channel, and `updated_at` is a channel's last-changed time. The API is a beta for Claude Enterprise organizations only.

| API name | Java | PHP | C# and Go |
| --- | --- | --- | --- |
| `slack_workspace_id` | `slackWorkspaceId` | `slackWorkspaceID` | `SlackWorkspaceID` |
| `slack_channel_id` | `slackChannelId` | `slackChannelID` | `SlackChannelID` |
| `include_inherited` | `includeInherited` | `includeInherited` | `IncludeInherited` |
| `updated_at` | `updatedAt` | `updatedAt` | `UpdatedAt` |